**I've connected a database and Slack to Claude Code through MCP. What's worth layering on top of those connections?**

Two patterns build on MCP, the protocol that connects Claude to external services.

The first is Skill + MCP. MCP provides the connection, and a skill (a markdown file of knowledge or instructions) teaches Claude how to use it well. For your database, the skill would document your schema and query patterns.

The second is Hook + MCP. A hook runs when Claude Code reaches a lifecycle event, and it can trigger an external action through MCP. With Slack connected, a post-edit hook could send a notification when Claude modifies critical files.